Switching between Claude Code and Claude Cowork without losing context is possible for HubSpot's Sejal Parikh because that context lives in one place, an Obsidian vault. Consistency of voice is handled separately: so that each draft reads as if Parikh had written it, the Staff Product Manager uses a dedicated skill, a writing style guide. Parikh shared this setup with Anthropic as part of advice for teams starting out with Cowork.